Which workspaces can a newly authorized engineer reach? For Claude Managed Agents (beta) on Claude Models on Google Cloud (Anthropic managed), the answer is all of the workspaces inside the Google Cloud project where the grant was made. The permission follows the project and covers each workspace in it. The system behind this behavior is Google Cloud IAM, which controls access on that platform, and the grant itself is an IAM role.